Hiding test content from a page covers only half of what is required when a Claude app is tuned over rounds against an eval (a hillclimb). A results page beyond `report.html` may still show something about a test-split case, such as its score for each variant, and that information is barred from shaping the next change. The display limit and the ban on acting on displayed test information both come from one rule, which is to keep the held-out set held out.